**Use case planning in The Complete Guide to Building Skills for Claude**

Anthropic's "The Complete Guide to Building Skills for Claude" tells authors to identify 2-3 concrete use cases a skill should enable before writing any code. Each use case is written as a trigger (what the user says), a list of steps, and a result. The guide pairs this with four planning questions: what the user wants to accomplish, what multi-step workflows that requires, which tools are needed (built-in or MCP), and what domain knowledge or best practices should be embedded.